**I'm new to all this and honestly I just want to stop re-explaining my to-do list and schedule to Claude every morning. Is there an Anthropic plugin for that?**

Look at the productivity plugin in Anthropic's anthropics/knowledge-work-plugins repository. It manages tasks, calendars, daily workflows and personal context so that you spend less time repeating yourself. Like most plugins in that collection, it comes with connectors, which link Claude to external tools through MCP servers. The productivity plugin lists eight of them: Slack, Notion, Asana, Linear, Jira, Monday, ClickUp and Microsoft 365. It was built for Claude Cowork and is also compatible with Claude Code.